**Sentry organization endpoints**

The organization endpoints in the `sentry-api` skill reference, part of Anthropic's claude-tag-plugins repository, are six GET calls to the Sentry REST API, where `{org}` is the organization slug:

```
GET /api/0/organizations/
GET /api/0/organizations/{org}/
GET /api/0/organizations/{org}/projects/
GET /api/0/organizations/{org}/repos/
GET /api/0/organizations/{org}/environments/
GET /api/0/organizations/{org}/tags/{key}/values/
```

In order, they return the organizations the token can see, one organization's details, its projects (with params `cursor` and `query`), linked source repos for commit and release linking, environments seen across the organization, and the distinct values of a tag key org-wide.